**The Terraform module for Claude apps gateway on AWS**

The anthropics/claude-code GitHub repository contains an example of running Claude apps gateway on AWS with Amazon Bedrock as the upstream. Its `examples/gateway/aws/terraform` directory is the Terraform equivalent of the example's `setup.sh` script: end-users provision and manage the gateway on ECS Fargate by running `terraform apply`. The whole AWS example, this module included, is offered as a working example rather than a supported production deployment.

The module's scope matches sections 1–7 of the AWS walkthrough, ECS track. It provisions security groups, a task IAM role and an execution IAM role, an ECR repository for the container image, RDS for PostgreSQL in private subnets, Secrets Manager secrets, and an ECS Fargate service behind an internal Application Load Balancer (ALB). No network is created, which is a difference from the GCP example. The VPC and private subnets must already exist and are handed in as variables.

That VPC needs NAT egress and at least two private subnets in different availability zones. The operator also supplies an ACM certificate for the internal gateway hostname and enables Bedrock model access in the console, with the one-time use case form submitted. Cross-region `us.anthropic.*` profiles need that access in each region the profile spans. Shared use calls for a remote backend, and the state, which holds secrets, must never be committed.

Five files make up the module. `versions.tf` pins the aws and random providers. `variables.tf` declares every input, with defaults that match those of `setup.sh`. `main.tf` holds the resources, and `outputs.tf` exposes the ALB DNS name and zone ID, the image, the roles and the DB endpoint. `terraform.tfvars.example` is a template that the operator copies to `terraform.tfvars` and edits.